**Q: Halfway through a Claude Fable 5.1 session I spotted a typo in my repeated reminder. The model can't see the old cleared copies anyway, so fixing them retroactively is harmless, right?**

It isn't harmless. Earlier turn-scoped system messages (the `role: "system"` entries with `clear_at: "next_user_message"`, in beta under `mid-conversation-system-clear-at-2026-08-21`) are still part of the conversation history after the Claude API clears them. Rewording one is an edit to an earlier turn, and so is deleting one. Either change invalidates the thinking blocks that came after that message, because a thinking block passes the API's prefix check only while everything before it is unchanged.

Leave the old copies as they are, typo included. Each turn gets a freshly appended copy, and the model reads only the newest.